"First switch to the `staging` branch" opens every task that a vineyard-tour booking site sends its agent, since the code otherwise arrives on the project's default branch. The developer would like the right version to be on disk from the start.

The optional `checkout` field of a `github_repository` resource in Claude Managed Agents handles this. Without it, the repository's default branch is checked out. It accepts two shapes: `{type: "branch", name: "..."}` for a branch and `{type: "commit", sha: "..."}` for a specific commit. A Python `resources` entry for this site:

```python
{
    "type": "github_repository",
    "url": "https://github.com/owner/repo",
    "authorization_token": os.environ["GITHUB_TOKEN"],
    "checkout": {"type": "branch", "name": "staging"},
}
```

To pin one exact revision instead, replace the last field with `{"type": "commit", "sha": commit_sha}`. The branch form uses the key `name`, and the commit form uses `sha`.